**Q: My reading of anthropics/commerce-agents is that the hooks behind streaming cards only look at data already in the session. Have I got that right, and which hooks exist?**

You have. Partial hooks, which enrich a component while its tool arguments are still arriving, are synchronous and join from session state only. The repository has seven of them across the two roles. The shopping agent's four are in `shopping_agent/enrichment.py`: `partial_products`, `partial_comparison`, `partial_plan`, and `partial_guide`. The merchant agent's three are in `merchant_agent/enrichment.py`: `partial_metrics`, `partial_digest`, and `partial_change_preview`. In the repository those directories are `shopping-agent/core/shopping_agent/` and `merchant-agent/core/merchant_agent/`.